A sales director tells Omar, the company's administrator, that Claude in her browser just trashed an email thread for her. Omar is surprised, because he had turned off deleting in the Outlook add-in.

The `mail.delete` entry in the Claude for Outlook manifest covers only the add-in installed from that file. Claude on the web, Claude Desktop, and any Claude for M365 add-in deployed without the setting can still delete mail through the Microsoft 365 connector.

To prevent that, Omar opens his Claude organization's connector settings and blocks three of the connector's tools:

```
outlook_trash_thread
outlook_batch_delete_messages
outlook_delete_draft
```

These three belong to the Microsoft 365 connector. Other connectors' tools for deleting mail are not covered by the manifest setting either, and they still work.